**Finding the Claude Code mod that covers your row**

One Claude Code mod can hide or draw over the row that another mod draws above the prompt. To identify it, disable the other mods one by one and watch for your row to return; the author of the mod whose removal restores it is the person to ask for a change. Use this method after ruling out an invalid tree and a size limit, meaning the debug log (from `claude --debug`) contains no `past the limits of the band`, `does not validate` or `ui.render hook skipped` line.